**Q: Ops added a redirect from our old collector URL to the new one, and Claude API spans stopped completely. Will the backlog flush once we sort it out?**

There is no backlog to flush. A `3xx` redirect from the endpoint is one of two conditions under which the Claude API disables an OpenTelemetry destination. The other is that all deliveries fail for 24 hours. The API doesn't follow redirects, so the destination has to use the URL that the redirect points to.

While the destination is disabled, the API drops the spans meant for it. Enabling it again resumes export of new spans, but the dropped ones are never sent, so your traces will have a gap for that period. To confirm the reason, hover over **Disabled** in the Delivery column of the Console's OpenTelemetry settings page.